**Trimming my Claude system prompt and tool definitions. How do I measure progress? (Python)**

Use `client.messages.count_tokens` in Anthropic's Python SDK. Pass it the model, system prompt, tools and messages of the request you want to size, then read `.input_tokens` from the result:

```python
client = anthropic.Anthropic()
bloated = client.messages.count_tokens(
    model=MODEL,
    system=SYSTEM_PROMPT,
    tools=TOOLS,
    messages=[{"role": "user", "content": question}],
)
print(bloated.input_tokens)
```

Take one measurement as a baseline, then repeat the call after each trim and subtract to see how many tokens you saved. That gives you a running view of prefix bloat, meaning the content such as embedded manuals, restated tool definitions and tool schemas that rides along at the front of every request.